The Celigo connector for Claude, according to Celigo's listing in the Claude marketplace, exposes Celigo's connectivity and composite services to agents. Celigo says these are backed by hundreds of connectors, and that the reason for exposing them is to give agents real business context for the problems they solve.